**Worked example: investigating lower sales with Windsor.ai for E-commerce**

Suppose a seller uses the Windsor.ai for E-commerce plugin in Claude, has connected several platforms, and suspects that sales have fallen. One possible order of work follows.

The seller first checks whether there was a change by running `/compare-store-periods`. For every connected store, this command compares the current period with the previous one on orders, revenue, average order value and units, and it reports what moved most. Next comes `/store-sales`, which gives orders, revenue and average order value over time across connected stores and names the best-selling products.

Stock is one thing to examine. The `/low-stock` command lists products that are running low, with the days of stock left at the current sales rate.

The shopping feed is another. Running `/merchant-center-issues` returns Google Merchant Center products that have errors or disapprovals. They are grouped by issue, and each issue comes with its fix.

For the Amazon side, the seller asks about sessions or conversion by ASIN or SKU, two kinds of product identifier. The `amazon-seller-central` skill covers such questions, along with Amazon sales, orders, units, revenue and inventory, and it can update listings.

Alternatively, the seller can give the job to `ecommerce-analyst`. This e-commerce analyst is intended for multi-step work across Shopify, Amazon Seller Central, WooCommerce, BigCommerce, Klaviyo and Google Merchant Center, and diagnosing a drop in sales is one of its stated uses.